**Questions and answers: hidden faults in AI-built MVPs**

Anthropic's "The Founder's Playbook: Building an AI-Native Startup" describes two ways a minimum viable product (MVP) can work and still be flawed, one structural and one concerning security.

**Is all technical debt unacceptable in an MVP?**
No. The guide considers some debt appropriate if it is managed before scaling, since it accumulates gradually and can be cleared over time or in a dedicated sprint. AI technical debt differs because it compounds.

**Why does it compound?**
If specs and architectural constraints are not written somewhere the AI can read, every session re-derives foundational decisions and they drift. The result is a codebase with no coherent mental model behind it, a problem that the guide says tends to surface late.

**What prevents that?**
The guide advises using Claude to document patterns to follow, dependencies to avoid, and tradeoffs with their reasons before Claude Code writes production code. Lacking such guardrails, Claude Code is forced to infer structural assumptions in each session. The guide says the functional but incoherent codebase that results wastes time and tokens, and that it sooner or later collapses and must be rebuilt.

**Does working code mean secure code?**
According to the guide, agentic coding tools produce code that works, which is not the same as code that is inherently secure. A vulnerability is invisible until exploited, so no natural feedback loop alerts a first-time founder.

**When should security be reviewed?**
The review belongs before any user touches the app or solution, which the guide sets as the minimum responsible threshold for release. Real users bring real data, exposure and consequences. The guide notes that bootstrapped startups of every era often postponed security until late in the build.